The Text editor tool, Memory tool, Computer use tool and Bash tool are examples of tools Claude can use on Amazon Bedrock's `bedrock-runtime` endpoint, where tool use is a supported feature. A second group, the server-side tools, is unavailable there. That group consists of web search, web fetch, code execution and advisor. The `bedrock-runtime` endpoint is the one that exposes Bedrock's `InvokeModel` and `Converse` APIs, so requests to either API can't rely on those four server-side tools.